A property-management firm wants Claude to read meter data from utility portals that offer no API. Its backend already has a job scheduler that saves progress between model requests, and the developer doesn't want a library taking over that cycle.

The browser toolset in Anthropic's Python and TypeScript SDKs, which is in beta, leaves that choice open. The developer supplies a driver, a subclass of `BetaAbstractBrowserToolset20260801` that operates the browser. The SDK's tool runner can run the agentic loop, but it is optional. Without it, the scheduler sends each request with the driver in `tools` and answers each member call (one browser action, such as `navigate`) with `tool_result` in Python or `toolResult` in TypeScript.

One duty comes with the loop. The browser use tool requires stopping at a turn's first failed call, so the remaining calls in that turn get an answer without being run.